**My `ant` tab completion in PowerShell disappears whenever I open a new window. How do I make it stick?**

You likely ran the command that enables completion without the one that persists it. For the `ant` CLI, Anthropic's terminal tool for the Claude API, this line turns completion on in PowerShell:

```powershell
ant '@completion' pwsh | Out-String | Invoke-Expression
```

To keep completion across sessions, append the generated script to your PowerShell profile:

```powershell
ant '@completion' pwsh >> $PROFILE
```

Two details apply to both commands. In PowerShell, `@completion` goes in quotes, unlike the bash, zsh, and fish versions, and the shell name that you pass is `pwsh`.